Signing in to the Windsor.ai search ads MCP (Model Context Protocol) server is part of setting up the Windsor.ai for Search Ads plugin in Claude. So is connecting a Google Ads, Microsoft Ads (Bing Ads) or Yahoo! JAPAN Ads account, or reconnecting one. The plugin assigns these setup steps, on the way to a first answer, to a skill named `search-ads-get-started`.